A team that collects Claude transcripts by polling the Compliance API might prefer to have them delivered as they occur. Claude Enterprise organizations have a push-based route for that. Inference hooks send a signed request containing the transcript to an HTTPS server the organization hosts and wait for an allow or deny verdict. If the server approves everything unconditionally and persists what it received after answering, it becomes an always-allow archiving server, the alternative to a polling loop.